The pagination cursor, the marker of how far a client has read through a set of Compliance API results, must stay unchanged when a request returns 429 Too Many Requests. The handling has three parts: keep the cursor at its current position, wait the number of seconds in the `retry-after` response header, and then retry the request.